Location, ownership controls, object lock, request payment, replication, metrics and inventory settings are among the things Anthropic can read when checking a Claude Platform customer's Enterprise Frontier Safeguards (EFS) bucket in Amazon S3. Those reads come from the statement `ReadBucketConfiguration`, while `ReadBucketTags` and `ReadIntelligentTieringConfiguration` add tags and Intelligent-Tiering settings. None of the three can change a setting. `s3:ListBucket` is narrower still, working only on prefixes `inventory/*` and `safeguards-data/inventory/*`. These permissions serve "Test setup" and later checks and belong to the verify role, `anthropic-efs-${RoleDigest}-verify`.